**Our agent conversations on Claude Opus 5.5 get long. Should I just trim old messages myself before each call?**

Prefer server-side compaction or context editing. Opus 5.5 has preserved thinking: each `thinking` block's `signature` records the `system` prompt, the `tools` and the messages that came before it, and the Claude API checks that record when you replay the block. Trimming old messages on the client is an edit, so later thinking is dropped or the request fails. The check compares the conversation as you sent it, so the API's threshold compaction and context editing don't count as edits. After a threshold compaction block, the check on `messages` restarts. The `system` prompt and `tools` stay checked across that block, so keep them unchanged.